**Export**, on the **Settings > Import & export** page of Claude Desktop (Claude for Government), writes your data to a zip file for moving to another computer. On the old computer, select **Export**, select **Export** again in the dialog, and choose where to save the file. If anything was skipped, the last screen lists it. The zip file is not encrypted. Keep it private, copy it only in a way your organization allows, and delete every copy once you no longer need it.